For a catering company's event-planning agent, a developer stored an OAuth credential for a calendar service's MCP server. That service renews tokens on a different host from the one that serves its tools, and the agent server never contacts the renewal host.

The setting to check on a self-hosted Claude Managed Agents server is `mcp.allowed_hostnames`. The server connects to a token endpoint only when the endpoint's host appears in it, and the rule covers two kinds of endpoints:

1. The token endpoints that refresh `mcp_oauth` vault credentials, the kind of stored credential in this case.
2. The token endpoints named by the OAuth authorization servers that you list for workload authorization grants.

The fix is to add the calendar service's token host to `mcp.allowed_hostnames`. In the second case, listing an authorization server isn't enough on its own: the host of the token endpoint that it names must be in the setting too.